**Q: I'm building an internal tool with Sign in with Claude, just for my team. Do I really have to go through Anthropic's review?**

You can skip it if the app is meant only for members of your Claude Console organization. Open the OAuth app's **Settings** tab, find **Who can link**, pick your organization, and save. The app's status changes to **Active** with no review.

**Active** has a narrower meaning in this setup: members can sign in, and people outside the organization cannot. If you might open the tool to others later, know that doing so can block members from signing in until Anthropic approves the app. Sign in with Claude is a beta service.